**`client.Beta.Models.List` in the Claude Go SDK**

`client.Beta.Models.List` lists Claude models with beta headers attached. It takes `anthropic.BetaModelListParams`, whose `Betas` field holds a slice of `anthropic.AnthropicBeta`. In the Go SDK for API version `2026-10-21` this replaces the older pattern on `client.Models`, because `ModelListParams` and `ModelGetParams` no longer have a `Betas` field.

```go
page, err := client.Beta.Models.List(ctx, anthropic.BetaModelListParams{
	Betas: []anthropic.AnthropicBeta{beta},
})
```